**Q: If I skip a few questions in the regulatory-legal cold-start interview, it just leaves those fields blank without telling me, right?**

No, the skill forbids that. In Anthropic's regulatory-legal plugin (claude-for-legal repository), Claude must never write the practice profile, meaning the configuration the plugin reads from, with silent gaps.

Before writing, Claude is to review the interview and list every question that was skipped or answered with a placeholder, saying: "Before I write your configuration, here's what's still open: [list]. Want to fill any of these now, or leave them as placeholders?" It then waits for your answer. Each placeholder that remains should be your deliberate choice to skip, and never a question that scrolled past unanswered.